Users of a meditation journal app chat with a reflective coach for months. The developer wants a "tidying up our history" notice that appears when old turns are being summarized and disappears when that is done.

The stream events of threshold compaction (beta `compact-2026-01-12`) provide both signals. In the Python SDK, a `content_block_start` event whose `content_block.type` is `"compaction"` marks the start, while `"text"` marks a text response. A delta of type `"compaction_delta"` means that the complete summary has arrived.

```python
with client.beta.messages.stream(
    betas=["compact-2026-01-12"],
    model="claude-opus-5-6",
    max_tokens=16000,
    messages=messages,
    context_management={"edits": [{"type": "compact_20260112"}]},
) as stream:
    for event in stream:
        if event.type == "content_block_start":
            if event.content_block.type == "compaction":
                print("Compaction started...")
        elif event.type == "content_block_delta":
            if event.delta.type == "compaction_delta":
                print("Compaction complete")
```

The two print calls are where the notice is shown and hidden.